**What `baseline/` holds**

`baseline/` is the directory that stores the first eval run in a hill-climbing effort, the loop of running an eval, changing a Claude-powered app and running again. That run uses the app with no modifications. It covers the full eval set, both train and test cases, at the rep count chosen for the effort, where reps are repeated runs of each prompt. The baseline is recorded in two places: this directory and `_state.json`.